**Q: After we moved from an older Claude model to a Claude 4.5 model, some answers end mid-sentence with a stop reason my handler has no case for. Is this a bug?**

If the value is `model_context_window_exceeded`, it is expected behavior. It means the Claude API accepted the request, the model began generating, and the output hit the limit of the context window (the space that holds the conversation history plus the new response), so generation stopped there.

Claude 4.5 models and newer do this by default when input tokens plus `max_tokens` exceed the window. Your older model would have returned a validation error for such a request, unless you sent the `model-context-window-exceeded-2025-08-26` beta header to opt in. Add a case to your handler for `stop_reason: "model_context_window_exceeded"`.